**Q: I want one reference run showing the best quality Claude can give on my eval while I cut costs. Which configuration, and is it mandatory?**

There are two candidates. One is the top-right cell of your model × effort grid, meaning the top tier at high effort. The other is the frontier tier that sits above the grid, run at low effort. Pick one and run it as a single quality probe. In the plan, label it a quality reference, separate from the cost walk that steps through cells looking for the cheapest pass. It is optional: on a tight budget you can drop it, and the quality ceiling then goes unmeasured.